**`permissions.defaultMode` in an agent view opened with `←`**

`permissions.defaultMode` of the target directory is the first place Claude Code looks for a permission mode when you dispatch a session from an agent view opened with `←`, the key that backgrounds your current session. If it doesn't apply, the new session takes the mode of the session you came from. The values `auto` and `bypassPermissions` take effect only from managed settings, a `--settings` file, or `~/.claude/settings.json`. A project-level value more permissive than your originating session's mode is refused. Agent view is in research preview.